Before dynamic creative tests on Meta catalog ads, an advertiser can have feed health, item-set eligibility and product ID joins reviewed by an AI agent skill. The Claude marketplace plugin Meta Ads Skills - Automations.app, whose developer is Automations.app, includes a skill for this review, and that skill is called meta-ads-catalog-ads.